"Raw Video Capture (Linux)" is an example in the Zoom plugin's Video SDK skill for Linux. The Zoom plugin, a Claude plugin for planning, building and debugging Zoom integrations, sits in the partner-built section of Anthropic's knowledge-work-plugins GitHub repository. The example says to use raw video capture when video frames are needed for one of three purposes: recording/transcoding, computer vision, or streaming to a third party. It describes its pattern as a minimal starting point for frame capture and downstream processing. The file is `partner-built/zoom-plugin/skills/video-sdk/linux/examples/raw-video-capture.md`.